Template awareness is a feature of Claude for PowerPoint, the add-in that brings Claude into PowerPoint for Pro, Max, Team, and Enterprise plans. The add-in reads four things in the open deck: the slide master, the layouts, the fonts, and the color scheme. It applies them when it generates slides and also when it edits existing ones. Its aim is to maintain template compliance without introducing off-brand elements.